**How much does each unlink method actually disconnect? I'd like narrowest to widest.**

Linked billing (Claude Platform OAuth, a beta service) offers these scopes of effect:

- A revocation request to `auth.claude.com` with `connection_id` ends that single connection.
- The same request with `user_profile_id` instead ends every connection your app has on that profile, including one the customer made after you stored your IDs.
- **Unlink** in a customer's row menu under **Linked customers**, on an app's **Overview** tab in the Claude Console, affects that app only.
- **Unlink** on the User profiles page ends the profile's connections to all of your apps, test apps too.

Whichever you choose, new requests that bill the customer stop until you exchange the code of a new approval.